**After round 4 of tuning my Claude app, I need to write the summary in `narrative.md`. Do I just describe what round 4 did?**

Cover the whole run. In the `/claude-api hillclimb` loop, `narrative.md` is a model-authored running executive summary of every harness change and its effect so far, including earlier rounds.

To produce it, read all of the `vN/change.md` rationales and all of the `vN/summary.json` results, where `vN/` is each round's directory. Then write one short paragraph that says which variant is currently winning and why, explained in terms of the changes. A typical sentence reads: "v4 has the best recall, but v3's prompt tightening traded a little recall for precision and nets the higher overall score."